The author of a documentation generator reads Claude's stream by hand and closes the connection once the last text block stops. He never sees anything to continue from.

He has enabled Resumable Messages, a Claude API beta (header `resumption-2026-10-08`) that lets a paused response be resumed with a token, and he is disconnecting too early. A paused stream ends with `content_block_stop`, `message_delta` and `message_stop`, in that order, and the token is in `message_delta`:

```sse
event: content_block_stop
data: {"type": "content_block_stop", "index": 1, "incomplete": true}

event: message_delta
data: {"type": "message_delta", "delta": {"stop_reason": "max_tokens", "stop_sequence": null, "stop_details": {"type": "max_tokens", "resumption": {"type": "available", "token": "Er0BCkYIBxgC..."}}}, "usage": {"output_tokens": 32768}}

event: message_stop
data: {"type": "message_stop"}
```

His reader should take the token from `delta.stop_details.resumption`, after confirming that the type is `available`.